After hitting the 5-hour limit in Claude Desktop's Code sessions, a user does not have to come back and send held messages by hand, because they go out when the limit resets. Editing, canceling, or sending a held message early all remain possible in the meantime. This automatic sending was introduced in v1.49585.0, released 2026-09-08.